When code in a `limited` Claude Managed Agents sandbox sends a vault or vault credential request that fails because the API key belongs to another organization, the Claude API responds with status 403. The call then has to be made from outside the sandbox. This case is identified by how the message starts:

```text
The organization that sent this request is not allowed from this sandbox.
```

Managed Agents is a beta feature, enabled with `managed-agents-2026-04-01`.